Claude Sonnet 5.5's system card is more than a report of safety evaluations. It also records the deployment decisions that were made for the model. Reading the card at https://www.anthropic.com/document/claude-sonnet-5-5-system-card therefore gives two kinds of information about Claude Sonnet 5.5: how its safety was evaluated, and what was decided about deploying it.